Elin's concert-listing connector links out to her own site, to several venue websites, and to a popular maps app made by another company. She would like none of these links to stop users with a confirmation, so she drafts a list containing all of them for her Claude Connectors Directory submission.

The allowed link URIs list, which suppresses Claude's **Open external link** prompt for declared destinations, accepts only what the submitting organization owns. Third-party domains are not allowed, and neither are URI schemes registered to apps the submitter doesn't publish. Entries Elin doesn't own are removed during review.

She keeps her own HTTPS origins on the list and drops the venues and the maps scheme. Links to the venue websites still work; users simply confirm before each one opens.